Ads that arrive paused, so that someone can review them first, are the behavior promised at the top of one Claude marketplace listing for Meta advertising on Facebook and Instagram. The same headline offers two jobs done from an AI agent: uploading ad creative in bulk and building campaigns. The plugin making that promise, which applies to every ad by its own description, is Lena by Extuitive.